A data scientist lining up Anthropic's November 2025 and August 2026 numbers on browser attacks wants to know whether the same judge scored both rounds. It did not. When Anthropic published results for its initial prompt injection evaluation alongside the general availability of Claude in Chrome on August 26, 2026, it explained that the grader model used in November was no longer available. Anthropic moved to a more capable grading pipeline and combined it with manual review of successful attacks. According to Anthropic, this method produces fewer false positives. A prompt injection is a hidden malicious instruction meant to redirect an AI agent, and the evaluation reports the success rate of such attacks, so the two rounds were graded by different methods.